At a restaurant, the operations lead is planning next week's payments. Suppliers have sent their charges, the rent and linen service recur every month, some amounts are overdue, and a few orders for equipment are still open.

The Xero plugin for Claude covers the outgoing side of the books with four tools: `get_bills`, `get_repeating_bills`, `get_aged_payables` and `get_purchase_orders`. Payables are amounts that a business owes to its suppliers, and an aged view groups them by how long they have been due. With the plugin added from the Claude marketplace, she can ask Claude about bills, recurring bills, overdue supplier balances and purchase orders in her Xero account. Claude's access through the plugin is read-only, so it retrieves these records without changing them.